When an active matter and a closed matter share a name in the litigation-legal plugin, the closed one is not lost: it stays preserved in `_archived/<slug>/`. The names themselves follow a simple format of lowercase text joined by hyphens, such as `vendor-xyz-nda`. The `matter-workspace` skill in Anthropic's claude-for-legal repository sets both rules, and it calls these matter names slugs.